`/privacy-legal:reg-gap-analysis [regulation]` and `/privacy-legal:policy-monitor` are two commands in the Claude for Legal `privacy-legal` plugin. The first diffs a new regulation against current policy and practice and produces a remediation plan. The second runs a weekly sweep that crawls outputs for drift between policy and practice and drafts policy language updates; it can instead answer a direct query about a proposed new practice.